**Q: If context gets generated for my chunks, do I pay for that every time a user searches?**

No. With contextual embeddings, the context is added to each chunk before the chunk is embedded, so the expense falls at ingestion and is paid once. The Claude Cookbook guide "Enhancing RAG with contextual retrieval" (September 13, 2024) put that one-time cost at about $3 for its dataset of 9 codebases when prompt caching is used, and it lists contextual embeddings alone as having no per-query costs. The $3 figure applies to that dataset with prompt caching. Reranking is the technique in the guide that charges on every search, at about $0.002 per query in API costs.